**Q: One of our analysts got through our agency login just fine, but Claude for Government then showed "Almost there" and "You signed in successfully, but you haven't been added to an organization yet." Is SSO broken?**

Single sign-on worked: your identity provider signed the person in. The problem is placement. Either no routing rule matched them, or the matching rule points to an organization that is deactivated. A routing rule places a person who meets its condition in an organization, and there is no default organization for a new person who matches none.

A tenant administrator should open the Identity and access page, find the person under **Rejected sign-ins**, and add a rule that covers them.